**Q: If a recalculated number disagrees with the supplied one, Pitch Agent's pitch-deck skill treats it as a plain arithmetic error, yes?**

No. The skill's `calculation-standards.md`, in Anthropic's anthropics/financial-services repository, treats mismatches as red flags to investigate and names likely causes for three of them:

- A projection that differs by more than 5% likely reflects a different base year, a different compound annual growth rate (CAGR) or rounding.
- A differing valuation multiple likely reflects a different metric definition, such as LTM vs. NTM (last vs. next twelve months) or Revenue vs. Net Revenue.
- A differing consensus likely means that certain data points were excluded or outliers were treated differently.

When in doubt, the file tells Claude to note the discrepancy in a footnote and show the calculation methodology.